**Five local MCP servers in Claude Desktop on 3P, five env helper scripts?**

One script can cover all five. For a `stdio` (local command) entry in `managedMcpServers`, Claude Desktop on 3P normally runs the `envHelper` script, which prints the server's environment variables as JSON, with `CLAUDE_CODE_MCP_SERVER_NAME` set to that entry's `name`. Branch on the variable, and handle it carefully: wrap it in double quotes, compare it against the names you expect, and never pass it to another command.

```sh
#!/bin/sh
case "$CLAUDE_CODE_MCP_SERVER_NAME" in
  tickets) echo '{"REGION":"eu"}' ;;
  wiki)    echo '{}' ;;
  *)       exit 1 ;;
esac
```